**Q: Found an MCP server that looks malicious. Who do I tell?**

Report it to Anthropic's Bug Bounty Program, at anthropic.com/responsible-disclosure-policy. That is the channel for malicious Model Context Protocol (MCP) servers. If you already added the server to Claude by URL as a custom connector, you can turn it off with its toggle in the chat **+** menu or remove it. On Free, Pro, Max, and Ultra plans, you remove it yourself at claude.ai/customize/connectors/yours. On Team and Enterprise plans, an Owner removes it for everyone in **Organization settings > Connectors**, and on Enterprise a member whose custom role includes managing the organization's libraries can too.